"Great product, but the delivery was slow." is the text that Claude Platform's Python SDK classification example sends to `claude-opus-5-6`, with `max_tokens` set to 1024. The prompt is only a short instruction followed by that text, inside a normal user turn, and it lists no fields. The fields come from the schema, which this structured outputs request supplies through `output_format`.

```python
from pydantic import BaseModel


class Classification(BaseModel):
    category: str
    confidence: float
    tags: list[str]
    sentiment: str


client = Anthropic()
feedback_text = "Great product, but the delivery was slow."
user_message = {"role": "user", "content": f"Classify this feedback: {feedback_text}"}

response = client.messages.parse(
    model="claude-opus-5-6",
    max_tokens=1024,
    messages=[user_message],
    output_format=Classification,
)
```